**`timeout` on the `Bash` tool**

`timeout` is the optional millisecond value in `BashInput`, the input of the built-in `Bash` tool in the TypeScript Agent SDK. Its meaning depends on how the command runs. For a foreground command it is capped at 600000 by default, and higher values are clamped. Combined with `run_in_background` on Claude Code v2.1.285 or later, it is the background time limit: 1800000 when omitted, and capped at 7200000 unless that cap is raised.

```typescript
const input: BashInput = {
  command: "npm run build",
  run_in_background: true,
  timeout: 3600000
};
```